A tech lead at a fitness startup has to draw a whiteboard overview of the live-class feature for two new hires. The app is written in Flutter on the Zoom Video SDK, and he needs to know how many boxes to draw and what goes in each.

The video-sdk skill of the partner-built Zoom plugin, in Anthropic's knowledge-work-plugins repository, describes the Flutter wrapper as four layers:

1. The core platform wrapper, made up of `ZoomVideoSdk` and the platform channel.
2. The session object, together with the user and session state models.
3. The domain helpers, which cover audio, video, chat, share, recording, live transcription, phone and subsession.
4. The event channel, which works through `ZoomVideoSdkEventListener` and `EventType` constants.

Four boxes are therefore enough for his drawing. App code resolves a helper or the session object to make a call and processes the resulting callback from the event channel.